**What is Base44? I saw the name in the Claude Marketplace.**

Base44 is an app-building platform powered by Claude and listed in the Claude Marketplace. Its purpose, as the listing describes it, is to let teams inside organizations build, ship and run their own internal apps, with no developer required. That covers three stages: making the app, putting it into use, and operating it afterward. The intended builders are the business teams that need the tools, such as sales, HR, finance and operations. Examples given for Base44 include a sales pipeline, a departmental dashboard, an onboarding workflow and a policy Q&A bot.